Losing access to the provider's model list keeps a self-hosted Claude Managed Agents server from finding a model newer than its release. With the `anthropic` provider, a gateway named in `ANTHROPIC_BASE_URL` might not serve the list. With the `bedrock` provider, the list permissions and the `inference.list_models` setting are what to review. Under either provider, the symptom appears when someone saves an agent that uses the model, and the save fails with `model is not supported`.